Organizations that already hold an Anthropic commitment can apply it to an AI search platform for marketers that is sold through the Claude Marketplace. This option depends on having an existing commitment with Anthropic. The product in question, powered by Claude and offered by AirOps, is the AirOps AI Marketing Platform.